**Finding Zoom Contact Center web API, event and method names**

A developer who needs the names of the APIs, events and methods that Zoom Contact Center offers on the web can find them collected in one file. It covers the engagement APIs for a Contact Center App, the events and methods of the Campaign SDK, the video client events and the Smart Embed event surface, and it links to the primary documentation on developers.zoom.us. This file is the Web Reference Map, part of the contact-center skill in the Zoom plugin for Claude, which Anthropic's knowledge-work-plugins repository on GitHub keeps in `partner-built/zoom-plugin`.